# Practice Problems with Solutions: Maintaining and Retiring MCP Tunnels

**Problem 1.** A developer on Claude Platform wants to try MCP tunnels. A colleague at a Claude Enterprise customer offers to share a removal procedure. What should the developer know?

*Solution.* On Claude Platform the feature is a research preview, and trying it starts with an access request at https://claude.com/form/mcp-tunnels. The colleague's procedure belongs to a different track, since Claude Enterprise has separate steps for removing a tunnel, responding to a compromised one and tracking expiry dates.

**Problem 2.** A team pinned its tunnel images by SHA-256 digest at launch and has not touched them since. Is the image recommendation met?

*Solution.* Only half of it. Digest pinning is correct, but images should also be kept updated, which means tracking new proxy releases.

**Problem 3.** A scheduled credential rotation is three weeks away when an operator begins to suspect a compromise. Which credentials are involved, and when do they rotate?

*Solution.* The server certificate and the tunnel token. The regular schedule covers normal operation, while suspicion of compromise calls for immediate rotation.

**Problem 4.** An engineer is tearing down a Helm-deployed tunnel and does not know whether it was set up with programmatic access. Which command removes the stored credentials?

*Solution.*

```bash
kubectl -n mcp-tunnel delete secret \
  mcp-tunnel mcp-tunnel-token mcp-tunnel-cert \
  --ignore-not-found
```

It handles both possibilities. Programmatic access leaves a single Secret named after the release, created by the setup component. The manual route leaves `mcp-tunnel-token` and `mcp-tunnel-cert`.